# Worked Example: Pausing and Resuming Span Delivery in the Claude API

An organization exports OpenTelemetry spans through two telemetry destinations that cover the same workspace. Each destination is an organization-level `BetaTelemetryDestination`: an OTLP/HTTP endpoint together with the headers sent on every delivery, the content of the exported spans, and the workspaces covered. One collector is going down for maintenance, so the team pauses its destination with the Claude API's beta Update a Telemetry Destination endpoint.

**Pause:**

```bash
curl https://api.anthropic.com/v1/organizations/telemetry_destinations/$DESTINATION_ID \
    -H 'Content-Type: application/json' \
    -H 'anthropic-version: 2026-10-21' \
    -H "Authorization: Bearer $ANTHROPIC_API_KEY" \
    -d '{"state": {"type": "disabled"}}'
```

Deliveries to this destination stop. Spans produced during the pause aren't delivered to it later, so this collector will have a gap for the maintenance window. The second destination keeps receiving the workspace's spans, because spans go to every enabled destination that covers the workspace. Had the first destination been disabled already, it would keep its `reason`.

**Resume:**

```bash
curl https://api.anthropic.com/v1/organizations/telemetry_destinations/$DESTINATION_ID \
    -H 'Content-Type: application/json' \
    -H 'anthropic-version: 2026-10-21' \
    -H "Authorization: Bearer $ANTHROPIC_API_KEY" \
    -d '{"state": {"type": "enabled"}}'
```

Deliveries start again. Enabling doesn't reset `delivery_health`, so an error recorded before the pause can still appear in the response. The team reads `last_error` together with the timestamps `last_error_at` and `last_success_at`, all under `delivery_health.traces`.

Both calls send a JSON body and authenticate with the API key as a bearer token. The `anthropic-version` header they include is optional for this endpoint, and so is `anthropic-beta`.